Matching every value that Anthropic recommends for Claude's security settings does not certify an organization or guarantee that it complies with any law or standard. Anthropic states this limit for the page in Organization settings that shows those recommendations, which it characterizes as guidance. That page is the Claude Enterprise security center, a beta feature announced in November 2026.